**Q: Before my company bought a Team plan, I did months of analysis in the Claude Science app on my personal subscription. Can that older work come into our organization too, or only what I did under the team?**

It usually can. Go to claude.ai/move-claude-science from the computer where you used the standalone Claude Science app, and choose which work to add to Claude. The selection can include work from another organization or account, such as the individual plan you had before your team's plan, provided it is stored on that computer. There is an exception: some organizations' work can't be added to a different organization. On Team and Enterprise, your admin may also need to allow it first, through the setting **Allow members to add previous Claude Science app work**.